# Decision guide: which permission mode for a Claude Code cloud session?

A permission mode sets how much Claude does without asking you. In a Claude Code cloud session, which runs on cloud infrastructure instead of your machine, there are three. At claude.ai/code, open the **+** menu of the input box, select **Permission mode**, and pick one.

| If you want | Choose | What happens |
| :- | :- | :- |
| To see the approach before any file is edited | **Plan** | Claude proposes an approach and waits for your approval before editing files. |
| Claude to proceed with little interruption | **Accept edits** | Most shell commands and most file edits go ahead without a question to you. |
| Actions reviewed, but not by you | **Auto** | A classifier reviews Claude's actions instead of asking you. |

Manual and Bypass permissions are not offered in cloud sessions.

Auto has two conditions. It doesn't appear if your organization has turned off auto mode. When it appears on claude.ai/code but is grayed out, select a model that supports auto mode.

Whichever mode you choose, write a specific task description before pressing Enter:

- Name the file or function. "Fix the failing auth test in `tests/test_auth.py`" gives Claude more to work with than "fix tests".
- Include the error output when you have it.
- Say what the correct behavior should be, in addition to the symptom you see.